Once keyword funnels are live on Instagram, each can be traced stage by stage: a Reel's views, then comments, direct message (DM) taps, links sent, page visits and finally sales, which are the ones the user reports. Funnels can also be compared with one another. The Claude marketplace listing for the Saypage plugin gives this reviewing and optimizing of already running funnels to the funnel-review skill.